Claude Desktop v1.2581.0 is the minimum version for the pane layout, terminal, file editor, and view modes in the app's Code tab. To update on macOS, open **Claude > Check for Updates…**. On Windows, open **Help > Check for Updates…**. If the app was installed from the Microsoft Store, update it in the Store.